Output comparison mode gave users of Anthropic's Developer Console a way to compare prompts by their results. Added on July 9, 2024, the mode displayed the outputs from different prompts side by side. It shipped in the same Developer Console release that let developers automatically generate test cases for their prompts using Claude.